A cloud-security scanner's engineers keep two linked Google Cloud projects, staging and production. They enabled Cyber Verification Program access for staging, and production still behaves as before. That is expected, because the program's access levels are set one account at a time, for each linked AWS account or Google Cloud project (one that the organization has proved to Anthropic it administers). With the organization already approved, open the Cyber Verification Program's page in Anthropic's Verification Portal and turn the levels on for production under **Access on linked accounts**. The portal can ask for billing details before it proceeds. The change can also take some time to reach the account, so an immediate retest may not show it. An organization that uses Enterprise Frontier Safeguards should read the EFS-specific steps first, as some platforms differ.